# Briefing for security teams: reviewing custom filtering instructions

**Subject.** The Claude Code Security Reviewer GitHub Action (anthropics/claude-code-security-review) lets a team replace generic assumptions with its own instructions for filtering false positives, which are findings that do not represent real vulnerabilities.

**Your role.** The action's documentation names team review as a best practice: the security team should review and approve the filtering instructions. It also recommends version control, with changes to the instructions tracked alongside the code.

**What the instructions are likely to contain.** The documentation lists four common customizations. Technology-specific exclusions remove findings that don't apply to the tech stack. Infrastructure assumptions record security controls that sit at the infrastructure level. Compliance requirements adjust the criteria to the organization's compliance needs. Development practices reflect the team's security practices and tooling.

**What to check.** Two of the documented best practices concern how the instructions are written:

1. They should be specific and include details about the security architecture. The documentation's example is "We use AWS Cognito for all authentication".
2. They should document assumptions by explaining why certain patterns are excluded. The example given is "k8s resource limits prevent DOS", in which k8s stands for Kubernetes and DOS for denial of service.

**Related note.** The README of the same repository recommends the Claude Security plugin's GitHub Action instead of this action.